Last spring, an escape-room company lost a weekend of hint generation because someone erased a Claude API secret that one server still used. Its developer is now moving the hint service from a legacy workspace key, which is tied to no person or service account, to a service account key. He wants a way back this time.

The Claude Console offers one, if the old key is retired in stages. Once the new key is deployed, he opens the API keys page (`platform.claude.com/keys/api-keys`) and chooses **Disable** for the workspace key. Next he confirms that hint requests still succeed. Deleting comes last, because **Delete** is permanent.

If requests fail after the key is disabled, **Re-enable** turns it back on. That option is unavailable while **Allow creating new API keys** is turned off. The same steps apply when the replacement is a personal key.